An SDK client already set up for client-side fallback raises an error once the request also asks the Claude API to retry refusals itself, so such requests need a client without middleware. Batches can't ask for these retries at all. Neither can token counting calls, which should be made with the ID of each model. Redeeming a fallback credit token also needs a request free of the field, even though a refused request that has it can still return a token. The field in every case is `fallbacks`, from the server-side fallback beta.